To make a piece of code see an outgoing Claude request first and the returning response last, register it first among the Anthropic SDK client's middleware. Middleware is the SDK's hook for intercepting requests and responses, and registration order decides the nesting: every middleware encloses the one that follows it. On the way out, execution goes from the earliest registered to the latest. On the way back it unwinds in reverse. In TypeScript, `middleware: [first, second]` makes `first` the outer layer, and in Go `option.WithMiddleware(first, second)` does the same.